**Equivalent of a string-to-string map?**

*Glossary extraction: terms vary per document. In ordinary JSON Schema I'd allow arbitrary keys. What works with Claude structured outputs?*

Model the map as a list of pairs. Arbitrary keys aren't available, since `additionalProperties` must be `false` and Claude returns only listed keys. In an array, each term becomes a value instead of a property name:

```json
{
  "type": "array",
  "items": {
    "type": "object",
    "properties": {
      "key": { "type": "string" },
      "value": { "type": "string" }
    },
    "required": ["key", "value"],
    "additionalProperties": false
  }
}
```

Here `key` holds the term and `value` holds its definition. Your code can turn the array back into a map afterward.